**Does anything on the self-hosted Agent Proxy respect `HTTPS_PROXY`?**

Yes, two kinds of traffic follow both `HTTPS_PROXY` and `NO_PROXY`. The first is the HTTPS calls that Claude Code's self-hosted Agent Proxy (beta) makes for itself: to the Anthropic API, to AWS, and to Google Cloud for its cloud identity and Secret Manager. The second is the GitHub traffic that it relays.

Other forwarded traffic ignores the variables and connects directly, including the Anthropic API calls that runners and sessions make, and so do OAuth 2.0 token requests. If your egress proxy's URL contains a password, store it in an `EnvironmentFile=` that only root can read, or read it from a Secret with `secretKeyRef`.